`--timeout 0` is the one difference between the two Docker Compose commands for stopping an MCP tunnel stack on Claude Platform (research preview). The flag is used for a suspected breach and left off for a normal teardown:

```bash
# Suspected breach
docker compose down --timeout 0

# Normal teardown
docker compose down
```

Helm deployments have no such split and run the same command in both situations:

```bash
helm uninstall mcp-tunnel -n mcp-tunnel
```